**Can't view the self-hosting documentation for Claude Managed Agents?**

A developer who opens a page about self-hosting Claude Managed Agents may first need to change organizations. Members of an organization with access should log in to the Claude Console, select that organization, and load the page again. Anyone whose organization hasn't been granted self-hosted Claude Managed Agents needs a different route, which is to ask their Anthropic account team for access.